Before building something new, a developer may want to check how other teams in the company already use an internal API, library or pattern. Usage examples of that kind can be pulled from across internal repositories by a skill in the Glean plugin for Claude. The name of that skill is find-examples.